Prompt caching pricing on the Claude API adds three per-million-token (MTok) rates to base input and output. A 5-minute cache write costs 1.25 times base input, a 1-hour cache write costs 2 times base input, and cache hits and refreshes use a multiplier that differs by model. Claude Sonnet 4.6 shows the pattern: base input is $3 / MTok, 5-minute writes are $3.75, 1-hour writes are $6 and hits are $0.30.